**When an ordinary coding request is declined**

A harmless programming request sent through the Claude API to Claude Fable 5.1 can sometimes end in a decline. The background is that this model runs safety classifiers, and such safeguards can produce false positives, meaning that benign input is treated as something to refuse. To recognize the case, look at the stop reason in the response. A declined request is marked as follows:

```json
"stop_reason": "refusal"
```